At month end, an accounts payable clerk has to track down one odd charge, check its history, look at the proof of purchase and possibly correct the record. His company uses Navan, and he wants to see whether the Navan plugin for Claude has tools for each step.

The plugin's marketplace listing names six admin tools about transactions:

```
expense___admin_searchTransactions
expense___admin_getTransactionDetails
expense___admin_getTransactionActivity
expense___admin_updateTransaction
expense___admin_getTransactionReceiptDownloadUrl
expense___admin_getTransactionReceiptOcr
```

Going by their names, they line up with his steps: searching transactions, getting a transaction's details and activity, and updating it. The last two concern the receipt, one named for a download URL and the other for OCR, the reading of text from an image. All six carry the `expense___admin_` prefix, which most of the plugin's listed tools share.